Only the developer's name is on the task, yet she knows neither who owns most of the family-run textile mill nor when it was registered. The mill's quality-inspection vendor asked it to apply to Anthropic from a link, for zero data retention or Enterprise Frontier Safeguards (EFS, in beta).

Most answers sit with other teams, so she should ask early:

- **Legal:** legal name and addresses; registration country, number and date; the majority owner, with any record of ownership.
- **Finance:** at least one publicly available figure (revenue, valuation, funding raised or number of employees) and its source.
- **Cloud admins, Product and Security:** Claude account IDs, details of outward-facing Claude products, and a security contact reachable 24/7.

Her own part is a government ID and a selfie, needed only if she hasn't verified her identity in Anthropic's Verification Portal.